**Decision guide: should a candidate decline include a reason?**

These questions follow the guidance that the hiring-screener skill in Anthropic's Small Business plugin gives Claude for drafting declines on an owner's behalf.

**Start from the default.** A decline is kind, prompt and honest, in that order. It holds a clear no and thanks for the time the candidate spent, and nothing more. No reason is required.

**Is the reason what actually happened?** If not, leave it out. The skill's example of an invented reason is "We went with someone with more experience" when that was not the case. The candidate may be able to check such a lie, and it is the kind that circulates.

**Is it true, factual and genuinely useful?** Then it is worth giving. The skill's sample concerns a missing certification:

```
For what it's worth: the 608 Universal is the piece that ruled it out for
this role. If you get it, send me a note — we hire a couple of times a year.
```

The skill values this wording as honest and actionable, and notes that it keeps a good person available.

**Is it a judgment call rather than a fact?** Stay general. In the skill's words, "Kind and vague beats specific and arguable."

**Does it touch anything on the skill's off-limits list?** It must never be written, even as a compliment.

**Is the reason that the applicant is overqualified?** That is not a rejection reason on its own. The skill calls it a conversation and tells Claude to flag the applicant for the owner instead of deciding.

**Has a declined candidate replied angrily?** Claude is told to draft nothing automatically. The reply is shown to the owner, who decides whether to respond at all.